"Coordinate agents" is a Phase 2 recommendation in Anthropic's financial services guide to building autonomous AI agents, where Phase 2 is the stage of expanding strategically after a pilot. The guide advises progressing from single agents to teams of agents, and its example has research agents feeding portfolio construction agents. It adds a caution about sequence: start simple workflows before attempting complex orchestration.